**The `multiagent` block and its automatic tools**

The `multiagent` block is what lets a Claude Managed Agents (beta) agent act as an orchestrator and delegate. Once it is set, the server automatically gives the orchestrator `create_agent`, `send_to_agent` and `list_agents`, and gives workers `send_to_parent`. You define none of these tools, and the orchestrator needs no tools of its own. In this Python SDK example, `client` is an `anthropic.Anthropic()` client and `worker` is an existing agent:

```python
orchestrator = client.beta.agents.create(
    name="search-orchestrator",
    model="claude-fable-5-1",
    multiagent={
        "type": "multiagent_20261001",
        "subagents": {
            "type": "enabled",
            "predefined_agents": [{"type": "agent", "id": worker.id}],
        },
    },
    betas=["managed-agents-2026-04-01"],
)
```